**Q: My agent in the Agent SDK workshop breakout seems to work and I've got time left. How can I check that it's actually robust?**

Anthropic's Agent SDK workshop suggests two stress tests for people who finish a breakout early.

The first is to go adversarial. Try to make your agent give a wrong answer, then work out what prompt change would have prevented it.

The second is to swap scenarios. Each breakout has a `data/` folder with the mock JSON that its tools read from. Copy another breakout's `data/` into yours and see whether your prompt still holds up.

Both tests point back to the system prompt, which you edit in your breakout's `config.py`.